`OTEL_EXPORTER_OTLP_ENDPOINT`, when a Claude apps gateway's managed settings use it to name a collector, decides where gateway sessions send OpenTelemetry as of Claude Code 2.1.265. Those sessions export directly to the named collector instead of going through the gateway's relay. Sessions with no named collector still use the relay. The release also added `user.email` and `user.groups` to the telemetry that Claude Desktop and Cowork send through a Claude apps gateway, matching terminal sessions.